A Resumable Messages turn can consist of several API requests: the first one pauses, and a resuming request carries the output further. Resumable Messages is a Claude API beta (header `resumption-2026-10-08`), and it has its own pricing rules, which explain how the requests of one turn are billed. Each response in the turn is separate. In a stream, every response starts again at `index` 0, and the resuming request sends the incomplete block again from its start, with `replayed` set to `true` on the deltas that the paused response already returned.